Before switching on Box access for an architecture studio, the IT lead wants to sketch where the project files actually travel. The studio uses Claude Desktop on third-party inference, and he isn't sure whether Anthropic sits in the middle.

With the Box connector in Claude Desktop on third-party inference, Anthropic is not in that path. Each device talks to Box directly through Box's remote MCP server at `https://mcp.box.com`, and neither Box data nor tokens pass through Anthropic's infrastructure.

His sketch needs a second arrow, though. Anything that Claude reads from Box, such as a design brief or meeting notes, becomes part of the conversation, and the conversation is sent to the studio's inference provider. So content that Claude reads leaves the device for the provider that runs inference.